**Q: We've always treated the eval harness's cost ledger as equal to what the Claude API charges. Tokens are tokens, so why would they differ?**

Cached tokens are where they can diverge. The Claude API bills them by exact token counts from the cache breakpoints. A harness ledger may count cache reads and cache writes some other way, and the same run can then show materially different costs under the two accountings. In one measured migration, a reduction of 43% against the old-model baseline on the harness ledger became about 40% once both arms were re-priced the way the API bills.

Before quoting any absolute cost, check how your ledger prices cache reads and writes. The price of a cache read differs by model, so a single flat figure won't fit all of them.